**Q: Could somebody paste the exact JSON for a single-turn reminder in a Claude Fable 5.2 tool loop? Gotchas welcome.**

With the Claude API beta `mid-conversation-system-clear-at-2026-08-21` enabled, append this directly after the `tool_result` message it concerns:

```json
{"role": "system", "clear_at": "next_user_message", "content": "Cite the file path in your reply."}
```

Two restrictions come with it. The content is `text` only, and the message takes no `cache_control` marker, so a prompt cache breakpoint goes on the user turn just before it. Claude Fable 5.2 has preserved thinking, meaning each thinking block's signature records the messages that preceded it, so the reminder stays in the history unchanged after it clears. If the same loop also runs on Sonnet 5.5, do not send a reminder after every tool result there.